Assuming that every Claude model older than the 4.6 generation has a date in its ID leads to mistakes on some platforms. Even within Amazon Bedrock the answer varies: `bedrock-runtime` includes the snapshot date for these models, and `bedrock-mantle` does not. The platforms that identify such models without a date are Amazon Bedrock (`bedrock-mantle`), Microsoft Foundry and Claude Platform on AWS, and the correct ID is in each one's model table.